**Checking whether a Cowork tool call worked and how long it took**

After a tool finishes running in Cowork, OpenTelemetry monitoring (Team and Enterprise plans) reports the outcome. `success` is either `"true"` or `"false"` as a string, `error` gives the message on failure, `duration_ms` gives the milliseconds spent, and `tool_result_size_bytes` gives the result's size. The call is described by `tool_name`, `tool_use_id`, `tool_parameters`, `tool_input` and, for tools from an MCP server, `mcp_server_scope`. With the standard attributes, `event.timestamp` and `event.sequence`, these fields make up the `tool_result` event.